**Odd one: I set up CMEK for our Claude Enterprise org on Tuesday morning, and a file that a colleague added to a project that afternoon won't come up in search. Did we break something?**

What you describe matches a known effect of setup. When a Claude Enterprise organization adds a customer-managed encryption key (CMEK), content added on that same day might be missing from search. It can stay missing until that content is next updated.

Your colleague's file was added on Tuesday, the day you added the key, so it falls in that group. The key takes effect up to a day after you add it, and project files added or updated after that point are indexed under your key.